Reviewers of automated plugin SHA updates get a single pull request rather than one per plugin, and its body points to the workflow run where validation happened. All passing updates are committed and pushed to `bump/plugin-shas` unless the `pr-branch` input names another branch, and `base-branch` is the repo's default branch when left unset. If the PR already exists it is updated. This is how the `bump-plugin-shas` action in the anthropics/claude-plugins-community repository finishes a run.